An event-venue group wants two reviewing helpers in one Claude plugin, one for catering orders and one for seating plans, and both authors named their file `reviewer.md`. The maintainer wonders whether someone has to rename.

In an upload to the Claude Enterprise Plugins API, no two agents may share a name, and the same holds for two commands or two skills. Folders can settle this case: an agent in a subfolder of `agents/`, or a command in a subfolder of `commands/`, has the subfolder in its name. This layout keeps the pair distinct:

```text
agents/catering/reviewer.md
agents/seating/reviewer.md
```

One exception changes the picture. A file or subfolder that the manifest (`.claude-plugin/plugin.json`) names directly does not get the subfolder in its name. If the maintainer lists these paths there, the helpers need different names, because a duplicate gets the upload refused with `400`.